Matter workspaces in the `is-this-a-problem` skill (product-legal plugin, anthropics/claude-for-legal) are governed by `## Matter workspaces` in the practice-level CLAUDE.md. For in-house users `Enabled` defaults to `✗`, and the skill then uses practice-level context. If workspaces are enabled and no matter is active, Claude is told to ask the user to run `/product-legal:matter-workspace switch <slug>` or say `practice-level`. Outputs go to the matter folder:

```
~/.claude/plugins/config/claude-for-legal/product-legal/matters/<matter-slug>/
```

The skill forbids reading another matter's files unless `Cross-matter context` is `on`.